`organization:manage` is the claude.ai permission needed to configure Inference hooks, the feature that sends governed prompts to an organization's AI security server for an allow or deny verdict. Two roles hold the permission, Owner and Primary owner, and no other role does. The organization type matters as well: Inference hooks are offered only to Claude Enterprise organizations.